`GET /v1/compliance/activities` on Claude Platform on AWS returns a list when the Compliance API is on, and an empty list counts as confirmation too. This request reads the Activity Feed, where Access Transparency events record someone at Anthropic viewing your data. Such an event can take up to 2 business days to appear in the list.